An engineering manager at a retail company, Olu, wants to know which jobs around API agreements his team could hand to a dedicated helper in Claude. The Swagger Contract Testing plugin from the Claude marketplace includes six agents: bdct-tester, pact-coverage, pact-generator, pact-implementor, pact-maintainer and pact-reviewer. Each has its own purpose. The bdct-tester agent drives Bi-Directional Contract Testing (BDCT) end-to-end, and pact-coverage runs Pact consumer coverage. New consumer tests and provider state handlers come from pact-generator, while pact-reviewer reviews consumer tests and provider verification code. The pact-implementor agent builds a Pact client library from scratch, and pact-maintainer handles Pact ecosystem maintenance. Olu should note that pact-coverage is also the name of one of the plugin's skills.